**I have a job with far more material than fits in one context window. What architecture should I use on the Claude Platform?**

Look at the orchestrator strategy: split the work into parts and hand those parts to lower-cost models. Work exceeding one context window is the situation it's meant for.

It's one of two shapes in which Anthropic measured a second model. The other, the advisor strategy, addresses a different problem: a lower-cost model that stalls only on hard decisions. Multimodel architectures are tradeoffs, exchanging cost for intelligence, and they're narrower levers than prompt caching, which was usually the largest in Anthropic's measurements. Enable caching first, then measure the orchestrated setup on your own workload.